**Hooks from the plugins we deliver through Claude Desktop stopped running in Code sessions. Which settings could cause that?**

Three settings in the JSON on the Enterprise Admin Console's **Claude Code** page can, because Code sessions follow that JSON's hooks and restrictions in Claude Desktop 19.56994.0 or later. In Code sessions, `allowManagedHooksOnly` and `disableAllHooks` also turn off the hooks of the plugins that you deliver through Claude Desktop. If you use `allowManagedHooksOnly` and want to keep one of those hooks, add the hook to the JSON. The third setting is `disableSideloadFlags`. When it is `true`, Code sessions start without the plugins that you deliver through Claude Desktop, so the plugins' hooks stop as well.